**Q: I'm brand new to Claude. When I hit send, there's a little pause where it looks like it's thinking. Is there anything short I can watch that explains what's happening there?**

Yes. Claude Academy has a video tutorial called "What happens when you talk to AI?", and it runs 5 minutes. Its subject is the moment you describe: you send a message, and the AI appears to be "thinking." The video walks through what is actually going on under the hood during that stretch. Its starting point is that AI models like Claude work by prediction, and it breaks down the prediction process behind every AI output. You can find it at https://academy.claude.com/tutorials/what-happens-when-you-talk-to-ai.